**Two host lists that must agree in a restricted cloud environment**

Running an agent in a cloud environment with `limited` networking brings a second host list into play. Claude Managed Agents (beta header `managed-agents-2026-04-01`) cross-checks the tool's list and the environment's list when a session is created or updated. A permitted domain on an enabled `web_search` or `web_fetch` tool that the environment does not include leads to a 400 error. There are two fixes: remove the entry from the tool's `allowed_domains`, or add the host to the environment's `allowed_hosts`, where an entry matches one exact host unless it starts with `*.`.